**Return values for a Go tool runner handler**

*The handler returns a union type plus an error. For a refusal, should I put "denied" in the text and return nil, or use the error?*

Use the error. In the Claude API Go SDK's beta tool runner (`BetaToolRunner`), a handler returns an `anthropic.BetaToolResultBlockParamContentUnion` and an `error`. In a `send_email` handler whose input has a `To` field, success fills `OfText` and returns `nil`:

```go
return anthropic.BetaToolResultBlockParamContentUnion{
    OfText: &anthropic.BetaTextBlockParam{Text: "sent to " + input.To},
}, nil
```

A denial or a failure pairs an empty union with the error:

```go
return anthropic.BetaToolResultBlockParamContentUnion{}, fmt.Errorf("denied by the user: %s", input.To)
```

When the sending step itself fails, return the same empty union with its `err`. A denial returned as an error reaches Claude as a `tool_result` with `is_error: true`.